Lena chairs an internal standards group at a company that depends on several Model Context Protocol (MCP) libraries. A colleague argues that the twelve-month gap between marking a feature deprecated and removing it guarantees every team a year of warning. Lena suspects the guarantee depends on something else.

She is right. SEP-2596, MCP's feature lifecycle and deprecation policy (created 2026-04-17), sets the twelve-month minimum window for features. It also notes that whether people can observe that window in practice depends on a separate matter: how long Tier 1 SDKs support a given specification revision. SEP-2596 left that support period open and pointed it to an amendment of SEP-1730, the SDK tiering system. Lena's group should treat the year of visible warning as dependent on SDK revision support, not on the feature window alone.